For `deny_reason`, the useful content is an instruction. This text comes from the AI security server, the service that judges requests in Inference hooks (Claude Enterprise organizations only), and the blocked user is the one who reads it. A sentence such as "Take the API key out of your message and send it again" names the kind of content to remove. The mistake to avoid is emitting a scanner code in its place, since nobody outside the team that runs the server can interpret one.